SEP-932 and several later Specification Enhancement Proposals (SEPs), all Final, cover governance and the proposal process of the Model Context Protocol (MCP). All are Process proposals except SEP-1302, which is Standards Track. Creation dates follow each:

- SEP-932: MCP governance (2025-07-08)
- SEP-994: shared communication practices (2025-07-17)
- SEP-1302: working groups and interest groups (2025-08-05)
- SEP-1850: PR-based SEP workflow (2025-11-20)
- SEP-2085: governance succession and amendment procedures (2025-12-05)
- SEP-2148: contributor ladder (2026-01-15)
- SEP-2149: group governance and charter template (2025-01-15)
- SEP-2484: conformance tests required for Standards Track SEPs to reach Final (2026-03-27)